The founder of a language-tutoring app built on Claude Sonnet 5 has a cost forecast with a jump in September 2026. She had planned to shorten lessons or raise subscription fees to absorb a higher model price that had been announced.

That jump can come out of the forecast. On August 10, 2026, the introductory pricing for Claude Sonnet 5, $2 / $10 USD per MTok (million tokens), became its standard price. The increase to $3 / $15 USD per MTok that had been scheduled for September 1, 2026, was cancelled. Her forecast should carry the $2 / $10 figures for Claude Sonnet 5 straight past September 1, and any billing logic she wrote to switch to $3 / $15 on that date should be removed.